**Q: Skill feels slow, and answers got worse. Why?**

Anthropic's "The Complete Guide to Building Skills for Claude" files that symptom, a skill that seems slow or responses that have degraded, under large context issues. It names three causes.

One is skill content that is too large. Another is having too many skills enabled simultaneously. The third is that all content gets loaded instead of using progressive disclosure, the alternative to loading everything at once. The guide's remedies are to optimize the size of SKILL.md, for instance by linking to detailed docs instead of placing them inline, and to reduce the number of enabled skills.